An operations manager at an asset manager has approval for one pilot project with AI agents. His team handles position matching, email requests, statement reviews and a morning update, and he has to pick which goes first.

According to Anthropic's guide "The AI Investment Firm", reconciliation is the usual place to start in middle-office operations. Reconciliation is the matching of positions, trades and cash, and the items that fail to match are called breaks.

The guide says operations work in general suits agents because it is high-volume, rule-bound and already measured by teams. In the reconciliation setup it describes, a scheduled agent pulls the files, code performs the matching, and the agent then handles each break by checking how similar ones were resolved, opening a case and drafting the follow-up. The manager's team would direct that work.